Scheduled deployments, identified by IDs that begin with `depl_`, are how Claude Managed Agents (beta) repeats an agent's work on a recurring cron schedule. Every firing of the schedule creates a session for the agent. The operation that creates one is CreateDeployment:

```
POST /v1/deployments
anthropic-beta: managed-agents-2026-04-01
```

The request also needs an `anthropic-version` header and an API key. In the Python and TypeScript SDKs the matching method is `client.beta.deployments.create`, and the SDK sets the beta header automatically.